Herogen, Delivery Hero's autonomous software delivery agent, is particularly effective at tasks that span large numbers of code repositories, according to the Claude case study on the company. Examples are infrastructure configuration updates and refactoring that would otherwise require an engineer to open each repo individually. Cross-repository changes across hundreds of codebases, previously a multi-day effort, were completed in minutes. The team of Rodrigue Schäfer, Vice President of Platform, has also seen pull requests that refactored over 50 files in a single repository.